**I'm new to this and a bit curious. If I give Claude some direction for a poster while it's using the canvas-design skill, how much weight is my input supposed to get?**

Your input is meant to be the starting point, not a fence. Anthropic's canvas-design skill, in the anthropics/skills repository, describes what Claude receives as "some subtle input or instructions by the user that should be taken into account, but used as a foundation; it should not constrain creative freedom." From that foundation Claude is told to create a design philosophy, meaning an aesthetic movement, and then express it visually.